**We have a retention policy that removes old projects. Shouldn't each removal show up in the Compliance API Activity Feed?**

It won't. When your organization's retention policy deletes a chat, project or published artifact, the Activity Feed writes no `claude_chat_deleted`, `claude_project_deleted` or `claude_published_artifact_deleted` activity. The absence of a `*_deleted` entry is therefore no evidence that the content is still around. What the feed does capture is an admin changing the policy itself: that edit appears as a `data_retention_periods` update within a `claude_organization_settings_updated` activity.